**Q: Is there an `ls` equivalent for folders inside a skill on an MCP server?**

Yes, but it is optional. The MCP Skills extension defines `resources/directory/read`, which lists a directory's direct children:

```json
{
  "jsonrpc": "2.0",
  "id": 4,
  "method": "resources/directory/read",
  "params": {
    "uri": "skill://code-review/references"
  }
}
```

The example uses protocol revision `2026-07-28` or later and omits the required `_meta` request metadata for brevity. The result contains a `resources` array whose items have `uri`, `name` and `mimeType`, such as `checklist.md` with `text/markdown`. Clients MUST NOT call this method unless the server declares `directoryRead: true` in its `io.modelcontextprotocol/skills` extension settings. That setting defaults to `false`, so an empty extension object means directory reading is unsupported.